`[settled]` is one of three tags that the launch-review skill in Anthropic's product-legal plugin (claude-for-legal repository) assigns to citations drawn from model knowledge. It marks stable, well-known statutory and regulatory references that are unlikely to have changed. The skill's examples are FTC Act § 5, GDPR Art. 33 and CCPA § 1798.100. The tag does not remove the need to check: a `[settled]` citation should still be verified before it is relied on to clear a launch, though at lower priority.